**`decision` and `resolved_count`**

`decision` and `resolved_count` describe the outcome in an `admin_connector_request_resolved` activity, which the Compliance API's Activity Feed records for Claude Enterprise connector requests. `decision` is `approved` when a key approves a request through the beta Connectors API, and `dismissed` when a key or an owner denies one. `resolved_count` gives the number of waiting members the decision answered. Setting or removing a block on requests is logged with the same two `decision` values.